Anthropic's tunnel proxy, mcp-proxy, runs in its container as a non-root user, and it has to read the server key file `data/tls.key`. That file is created by OpenSSL with mode `0600`. To make the key readable for the proxy, the mcp-tunnels plugin's `/create-docker-mcp-tunnel` command ends its certificate step with a permission change that it marks as required:

```bash
chmod 644 data/tls.key
```